While tidying configuration on a new work laptop, Ingrid sees Claude Code stop and ask before editing a file that holds her organization's settings. Later she starts a review in a freshly cloned repository and wonders whether git runs before the folder's trust is checked.

Two changes in Claude Code version 2.1.314 explain this. Claude's file tools now ask before editing the local copy of an organization's server-managed settings, as they do for the user's own settings files. The prompt Ingrid saw is that check, and the edit waits for her answer.

The second change concerns `/ultrareview`, which now checks workspace trust before it runs git. The command `claude ultrareview` does the same, so both forms follow one order in her cloned repository: trust check first, git afterward.